**`monitor_batch` and `process_results` in the Claude Cookbook batch example**

`monitor_batch` and `process_results` are helper functions defined in the Claude Cookbook's Python example for the Message Batches API (October 8, 2024). `monitor_batch` polls `client.beta.messages.batches.retrieve`, a beta-namespace SDK method, until `processing_status` is `"ended"`, then returns the batch. `process_results` reads the individual results. The example chains them with a status check in between, starting from `response`, the object returned when the batch was created. A shortened version follows.

```python
import time
import anthropic

client = anthropic.Anthropic()

def monitor_batch(batch_id, polling_interval=5):
    while True:
        batch_update = client.beta.messages.batches.retrieve(batch_id)
        if batch_update.processing_status == "ended":
            return batch_update
        time.sleep(polling_interval)

def process_results(batch_id):
    for result in client.beta.messages.batches.results(batch_id):
        print(result.custom_id, result.result.type)

batch_status = monitor_batch(response.id)
if batch_status.processing_status == "ended":
    process_results(batch_status.id)
```